Team lead Oskar committed approvals for his project's MCP servers to the shared `.claude/settings.json`, hoping new hires would skip the prompts. A newcomer cloned the repository, hadn't yet accepted the folder's trust dialog, and found the approvals had no effect.

```json
{
  "enabledMcpjsonServers": ["memory", "github"]
}
```

Claude Code is behaving as designed. Both `enabledMcpjsonServers` (approve servers in `.mcp.json` by name) and `enableAllProjectMcpServers` (approve all of them) may go in any settings file. In a folder whose trust dialog hasn't been accepted, however, Claude Code ignores them in the shared project file. It honors them there from user settings, managed settings and the `--settings` flag.

The rule covers the session itself and also the commands `claude mcp list` and `claude mcp get`. The newcomer can accept the trust dialog, or put the key in `~/.claude/settings.json`.